Uploading financial files one by one can be skipped when the documents already sit on a person's computer. In that case the person can use Claude Desktop, which is able to read the tax returns, statements and other files for a financial plan analysis straight from the folder that holds them.